**The `--elicit` flag of `mcpdo connect`**

`--elicit` sets which elicitation modes `mcpdo` advertises to a Model Context Protocol (MCP) server. Elicitation is a question that the server asks in the middle of a call, in form mode or URL mode. The values `url`, `form` and `both` choose the advertised modes, and `both` is the default. The value `off` keeps the server from asking at all. `mcpdo` is an experimental client in `@modelcontextprotocol/inspector`.

```bash
mcpdo connect my-server --elicit off
```